An internal deployment agent has an instruction file describing the company's release checklist. It scores well on the eval, yet in daily use the agent sometimes ignores the checklist. The developer then notices that the eval pastes the file into the system prompt, while the real app leaves the model to discover it.

Those two setups measure different things, and the `/claude-api hillclimb` workflow, which improves a Claude-powered app over repeated eval rounds, asks which one is wanted whenever the target is a skill or instruction file. Appending the file directly to the system prompt isolates whether the content is good. Loading it through the app's real skill-discovery path also tests whether the model finds and uses it.

Both are valid. This developer cares about discovery, so she chooses the real path, and Claude makes sure the eval runner loads the file that way.